The checklist drafted by an engineer at an agricultural advisory startup reads: create the staff organization, then sign the terms. The organization that serves farmers through Claude has a retention arrangement covering all of it, and the engineer expects the new one to inherit that automatically.

The order is backward. That arrangement is Legacy zero data retention (Legacy ZDR), and the terms are those of Enterprise Frontier Safeguards (EFS), a beta on Claude Platform. When the organization carrying customers' traffic has Legacy ZDR for the whole organization, it is copied to a new internal organization (the separate one for staff use) only if the EFS terms are accepted before that organization is created.

The corrected checklist accepts the EFS terms first and creates the internal organization second. Done in the original order, Legacy ZDR isn't copied.